**`rbac_groups()`: create, retrieve and update (Anthropic Rust SDK)**

`client.beta().organization().rbac_groups()` is the Anthropic Rust SDK's beta resource for an organization's RBAC (role-based access control) groups. Three of its methods return `BetaRbacGroup` when awaited. `create(RbacGroupCreateParams)` sends `POST /v1/organizations/rbac_groups`. `retrieve(RbacGroupRetrieveParams)` sends `GET /v1/organizations/rbac_groups/{rbac_group_id}`. `update(RbacGroupUpdateParams)` sends `POST /v1/organizations/rbac_groups/{rbac_group_id}`, the same path as `retrieve` with a different HTTP method.

```rust
// params: RbacGroupCreateParams
let group = client
    .beta()
    .organization()
    .rbac_groups()
    .create(params)
    .await; // BetaRbacGroup
```